An admin on a Claude Enterprise plan who wants Claude Code's Default option to land on a chosen model can pick that model in the claude.ai admin console. The choice can cover every member or only those in a given custom role. Members need Claude Code v2.1.196 or newer and a session authenticated with the Anthropic API. The setting behind this is called the organization default model.